A morning plant pulse run can execute on one calendar date while reporting on a different production day. The claude-for-manufacturing plugin dates each pulse day record by the site's day-boundary rule, taken from `## Plant context`, rather than by when the run took place. The record also spells out which convention applied, such as "day starts 07:00; third shift belongs to the day it started". The date goes in `production_day`, and the convention goes in the required string `day_boundary`.